**What a C# tool needs before the tool runner can execute it**

Before the Claude C# SDK can run a tool automatically, it needs a name, a description of the tool and its inputs, and code to execute once Claude asks for it. The beta tool runner, which handles the loop of tool calls and results, gets all three from one object. The description and JSON schema go in a `BetaTool` assigned to `Definition`, the code is the `Run` delegate, and the containing object is a `BetaRunnableTool`.

```csharp
var greetTool = new BetaRunnableTool
{
    Name = "greet",
    Definition = new BetaTool
    {
        Name = "greet",
        Description = "Greet a person by name.",
        InputSchema = new InputSchema
        {
            Properties = new Dictionary<string, JsonElement>
            {
                ["person"] = JsonSerializer.SerializeToElement(new { type = "string" }),
            },
            Required = ["person"],
        },
    },
    Run = (toolUse, _) =>
        Task.FromResult<BetaToolResultBlockParamContent>($"Hello, {toolUse.Input["person"].GetString()}"),
};
```